The Retrieval Augmented Generation (RAG) module of "Claude with Amazon Bedrock", a Claude Academy course, opens with an introduction to RAG and continues with text chunking strategies and text embeddings. It then presents the full RAG flow, followed by a lesson on implementing that flow. The remaining lessons cover BM25 lexical search, a multi-search RAG pipeline, reranking results and contextual retrieval, and a quiz ends the module.